**One of my MCP tools returns images. Can Claude Code do anything with them afterwards, such as open one from Bash?**

Since Claude Code 2.1.283, yes. An image that an MCP tool returns is now also written to a file, so Bash, Read and other tools are able to open it. The release improved the `/mcp` tool list too: more tools fit on screen at once, you can scroll with the page keys or the mouse, and any tool your organization has blocked carries a warning icon.